**Test connection**

**Test connection** is a button under **Connection status** in Claude's auto-connect setup for a connector. It runs the connection test for Enterprise Managed Auth, available on Claude Team and Enterprise plans, after the issuer is registered in the test workspace. The results show which step failed, what Claude sent and received, and the decoded claims of the identity assertion, the signed JWT that Claude presents to the connector's authorization server.